To protect users' safety and privacy, Anthropic keeps certain information out of storage even for people who have opted in to saving sensitive topics. Criminal history, immigration status, sensitive identification numbers such as an SSN or government ID number, and anything violating the company's Acceptable Use Policy (AUP) are among the items not stored. The user is told whenever an update cannot be made for this reason. These limits are part of Claude's memory as announced August 25, 2026.